**Q: Poptin shows up in the description of Automations.app's Cafe24 skills. It's optional, correct?**

Correct, going by the Claude marketplace listing. The plugin, "카페24 매출·전환율 개선 스킬 - Automations.app", is a set of 10 Korean-language skills for improving the sales and conversion rate of Cafe24 (카페24) shopping malls. Its listing closes with the sentence "팝틴은 필요한 경우에만 선택 사항으로 안내합니다." In English, that says Poptin (팝틴) is suggested only when it is needed, and then as an optional choice. The statement carries two limits: the suggestion depends on there being a need for it, and Poptin is presented as an option.